Terraform has built the Google Cloud Storage bucket for a laundromat-payments chatbot, and the developer starts drafting a payload with the project number, bucket name, and region so that Anthropic can inspect it.

No payload is needed. In customer-owned storage for Enterprise Frontier Safeguards (beta) on Claude Platform, the bucket was already registered as an External Storage, which is Anthropic's record of it. The Admin API's activate request has no body and takes just that record's ID. After the apply, wait 10 minutes for the grants to take effect, then run this with the Python SDK:

```python
client = anthropic.Anthropic()

storage = client.beta.organization.external_storage.activate(
    "estrg_01SDCCSbTxrXDpWc1phhtcfK"
)

print(f"status: {storage.status.type}")
```

A status of `available` means that every check passed. Clicking **Test setup** in the Claude Console issues the identical request.